**Worked example: reading a Claude Tag Bundle Domain**

An administrator calls Get Bundle Domain, a beta Claude Tag organization endpoint of the Claude API, and wants to understand the result. The endpoint returns a `BetaClaudeTagBundleDomain` object, which represents a network rule of a Bundle. Such a rule allows or blocks requests in the sessions that can use the Bundle. Here is Anthropic's example 200 response:

```json
{
  "id": "apr_01SvpyRQK3nN6eH9uhRA7n1q",
  "action": {
    "type": "allow"
  },
  "bundle_id": "capp_011CZkZjLP1cWxj5EtMmdgbq",
  "created_at": "2026-12-01T17:00:00Z",
  "match": {
    "condition": null,
    "hosts": ["example.com"],
    "methods": ["GET", "HEAD", "OPTIONS"],
    "path_patterns": ["^/docs(/|$)"],
    "ports": [443]
  },
  "read_only": false,
  "type": "bundle_domain",
  "updated_at": "2026-12-01T17:00:00Z"
}
```

Start with `action`. It is an object rather than a bare string, and its `type` field reads `"allow"`, so this is an allow rule.

Move next to `match`, which has five fields. The `hosts` list holds `example.com`, and `methods` holds `GET`, `HEAD` and `OPTIONS`. There is one entry in `path_patterns`, `^/docs(/|$)`, and one in `ports`, the number 443. The fifth field, `condition`, is `null`.

Six other fields sit at the top level beside `action` and `match`. The `id` and `bundle_id` fields identify the rule and its Bundle. The top-level `type` is `"bundle_domain"`, which is distinct from the `type` nested inside `action`. The flag `read_only` is `false`. Finally, `created_at` and `updated_at` carry the same timestamp here, `2026-12-01T17:00:00Z`.